Nadia leads a twelve-person team at a logistics startup, and so far she has given everyone the same broad access to the company's API account because she wasn't sure what else was possible. Her designer can see things he never needs, and her finance contact asks her for cost numbers every month.

The Claude Console handles this with a role-based access system, in which each person's role decides what they can see and do. There are six distinct roles: User, Claude Code User, Limited Developer, Developer, Billing, and Admin. Each one carries its own permissions and capabilities, designed to help teams manage API access securely. Nadia, as an Admin, can manage users and their role assignments, so she can make the designer a User, the finance contact Billing, and her engineers Limited Developer or Developer.